**How to get listed in the Claude Marketplace**

Anthropic presents the Claude Marketplace, launched September 23, 2026, as an easier way for builders and partners to reach teams using Claude, and as one destination where customers find tools and services. Companies that build tools, products or services for Claude customers can be listed, and there are three paths in.

**Step 1: Identify what the company offers.** The choice of path depends on whether it is building for teams that use Claude, selling a Claude-powered agent or product, or offering consulting or systems integration.

**Step 2: Follow the matching path.**

- *Building for teams that use Claude.* Create a connector or plugin. These are built with the Model Context Protocol (MCP) and Agent Skills, which Anthropic describes as open standards that it pioneered.
- *Selling a Claude-powered agent or product.* Apply to list it on the marketplace. This path begins with an application.
- *Offering consulting or systems integration.* Join the Claude Partner Network, whose members include consulting partners and system integrators. Joining is how such a firm appears in the marketplace.

**Step 3: Know what each path leads to.** A connector or plugin becomes something customers can add. After an agent or product is listed, teams can buy it using a portion of their committed Anthropic spend, the spending they have committed to Anthropic. A firm in the Claude Partner Network can be found in the marketplace by Claude customers, who can then connect with it.